A marketing coordinator working in Cowork has auto mode on, the permission mode in which actions can be approved automatically. A colleague sends her a link to a campaign artifact he made, and when Claude goes to read it, she gets a question first. She had expected auto mode to let it through.

This is the intended behavior since Claude Code 2.1.257. In Cowork and in claude.ai cloud sessions, reading an artifact that isn't yours now always asks you first, even in auto mode. What triggers the question is ownership: the artifact belongs to her colleague, not to her. Being in auto mode does not skip it. To let Claude read the campaign artifact, she answers the prompt when it appears.